# Worked example: from one MCP server to two in Python

A developer uses the Anthropic Python SDK with the MCP connector, the beta feature that joins Messages API requests to remote Model Context Protocol (MCP) servers. The starting call exposes all of one server's tools under default settings:

```python
client = anthropic.Anthropic()

response = client.beta.messages.create(
    model="claude-opus-5-6",
    max_tokens=1000,
    messages=[{"role": "user", "content": "What tools do you have available?"}],
    mcp_servers=[
        {
            "type": "url",
            "url": "https://example-server.modelcontextprotocol.io/sse",
            "name": "example-mcp",
            "authorization_token": "YOUR_TOKEN",
        }
    ],
    tools=[{"type": "mcp_toolset", "mcp_server_name": "example-mcp"}],
    betas=["mcp-client-2025-11-20"],
)
```

**Adding a second server.** A single request may connect to several servers. The developer appends another entry to `mcp_servers` with its own URL and the unique name `second-mcp`. Since every server name needs exactly one toolset referring to it, `tools` grows in step:

```python
tools = [
    {"type": "mcp_toolset", "mcp_server_name": "example-mcp"},
    {"type": "mcp_toolset", "mcp_server_name": "second-mcp"},
]
```

**Changing the model.** Any replacement for `claude-opus-5-6` must also support the connector. The other Opus choices are `claude-opus-5-5`, `claude-opus-5`, `claude-opus-4-8`, `claude-opus-4-7`, `claude-opus-4-6` and `claude-opus-4-5-20251101`. Sonnet is covered by `claude-sonnet-5-6`, `claude-sonnet-5-5`, `claude-sonnet-5` and `claude-sonnet-4-6`, and Haiku by `claude-haiku-5-5` and `claude-haiku-4-5-20251001`. The Fable options are `claude-fable-5-2`, `claude-fable-5-1` and `claude-fable-5`. For Mythos, the developer can pick `claude-mythos-5-2`, `claude-mythos-5-1`, `claude-mythos-5` or `claude-mythos-preview`.